# Troubleshooting: a memory store disappeared from the list after a dreaming session

**Symptom.** After a cleanup of a Claude Managed Agents memory store (beta), an inventory script written with the Python SDK shows a new store, and the original is missing from the output of `client.beta.memory_stores.list()`.

**Background.** A dreaming session consolidates a store's fragmented content into a separate new output store. The original is not modified. The recommended follow-up is to switch sessions over to the output store and then archive or delete the original, and either action removes it from a default listing.

**Check.** The `list` operation leaves out archived stores unless asked. Run it again with the option turned on, where `client` is the SDK client:

```python
for memory_store in client.beta.memory_stores.list(include_archived=True):
    print(memory_store.id, memory_store.name, memory_store.archived_at)
```

Scripts in other languages set `includeArchived` (Java, PHP) or `IncludeArchived` (C#, Go) to `true`.

**If the original now appears,** it was archived, for example by `client.beta.memory_stores.archive(store.id)`. An archived store is read-only and cannot be attached to a new session. The change cannot be undone: stores support `create`, `retrieve`, `update`, `list`, `archive` and `delete`, and unarchiving is not among them. Any code that still attaches the original's ID has to move to the output store.

**If it is still absent,** check whether the cleanup called `DELETE /v1/memory_stores/{memory_store_id}`. That call removes a store permanently, with its memories and versions.

**Prevention.** Keep the order fixed: run the dreaming session, switch every session configuration to the output store, and only then retire the original. Inventory scripts that should account for retired stores need `include_archived=True`.